**How to replace the card on a Claude Pro, Max, or Ultra plan and retire the old one**

These steps apply to subscriptions purchased on the web. Replacing a card and deleting the old card are two separate actions, and the first does not perform the second.

*Part 1: put the new card in place*

1. Click your initials or name in the lower left corner of Claude and select "Settings".
2. Go to Settings > Billing.
3. Click "Update" beside your default payment method.
4. Type in the new card details.
5. Click "Update" to save.

The card you entered is now the default, and it is charged the next time the subscription renews. The same form is used to edit other billing details.

*Part 2: delete the old card*

Your earlier card remains saved after the change, and it usually still shows in the list of payment methods. Depending on your account, a saved card may be charged when the default card is declined, so remove the old card if you do not want it used.

1. Find the old card in Settings > Billing.
2. Open the three-dot menu (More actions) next to it.
3. Choose "Remove".

Two conditions block removal. The default payment method can't be removed, so another card has to become the default first. A card also can't be removed while the subscription or an unpaid invoice is still using it.

Once the removal succeeds, that card is not used for future renewals or for auto-reload unless you add it back.